**The automatic caching surcharge**

The automatic caching surcharge is money spent on Claude API cache writes that no later request reads. It appears when a prompt closes with per-request material such as retrieved rows or a single-use question. The top-level `cache_control` field puts the breakpoint after that material, so each request pays the write premium on it. An explicit marker at the end of the shared portion is the remedy.

```json
"content": [
  {"type": "text", "text": "<shared examples>", "cache_control": {"type": "ephemeral"}},
  {"type": "text", "text": "<one-off question>"}
]
```